**Q: Column headers like 2024A and 2025E in the initiating-coverage templates: what do they mean?**

They separate historical years from projected ones. The revenue and expense table templates in Task 2 (financial modeling) of the initiating-coverage skill, part of the equity-research plugin in Anthropic's financial-services repository, place years across the columns and line items down the rows. Four historical years marked "A" come first, 2021A through 2024A, and five projected years marked "E" follow, 2025E through 2029E. The header of the R&D table shows the pattern:

```
Research & Development  2021A   2022A   2023A   2024A   2025E   2026E   2027E   2028E   2029E
```

The same nine columns appear in the templates for revenue by product, by geography and by channel.